**Q: If I pre-approve Read, Glob and Grep for an unattended review agent, are all three limited to my repo?**

Not by the grants alone. The Claude Cookbook scheduled repository reviewer (Claude Agent SDK, Python) sets this, where `repo` is an absolute path:

```python
allowed_tools=[f"Read(/{repo}/**)", "Glob", "Grep"],
permission_mode="dontAsk",
```

The `Read` grant is scoped to the repository path. Under `dontAsk`, the mode that never prompts and denies anything not pre-approved, a read outside that path is denied as a tool error. `Glob` and `Grep` are bare grants that approve the whole tool, so the recipe confines them with `deny_reads_outside_repo`, a PreToolUse hook that inspects each call and denies paths resolving outside the repository.

Keep the rendered `Read` rule's double leading slash. With a single slash the rule matches nothing, and every read is denied under `dontAsk`.